An IT director is comparing ways to give staff assistants that understand the business. Her teams use Claude alongside a few other AI applications, and she has two questions: can automation be shaped around how her company works, and will company knowledge be available in more than one app?

Glean's listing in the Claude marketplace speaks to both. On automation, it says that custom agent workflows "enable powerful automation tailored to your organization." On shared knowledge, it presents Glean as an AI assistant's "enterprise memory," meaning that it gives Claude and other MCP-enabled applications deep knowledge of the company's context "wherever you work." These are the listing's own claims. The condition for her other applications is that they be MCP-enabled, since Glean delivers its context through its Remote MCP server. She can check each of her teams' apps against that requirement.